A utility company's developer runs an internal maintenance-log analyzer on Amazon Bedrock. His team has used Claude with zero data retention so far, and he wonders whether Claude Opus 5.6 can slot in on the same basis.

Claude Opus 5.6 is a Covered Model, and the 30-day retention requirement for such models applies wherever they are offered, cloud providers included. An organization that uses Claude through a cloud provider should ask its account team whether it can use the model there with zero data retention. On Amazon Bedrock specifically, AWS can also confirm eligibility.

Until eligibility is confirmed, he runs Claude Opus 5.6 with 30-day retention. On Amazon Bedrock, retained data stays within the cloud provider's environment, and the platform's own documentation gives the enablement steps. These eligibility rules exclude requests that use Enterprise Frontier Safeguards and apps that use App Attest.